**Running one Claude Code session with a different agent**

When the `agent` setting in Claude Code names one agent but today's session calls for another, there is no need to edit the setting. Naming the agent on the command line takes priority over the configured value for the session being started. The flag for this is `--agent`. To start a session with an agent called `my-custom-agent`, whatever the `agent` setting contains, run:

```bash
claude --agent my-custom-agent
```